**hypervisorlaunchtype and Cowork in Claude Desktop for Windows**

`hypervisorlaunchtype` is the boot setting that shows whether the Windows hypervisor launches at boot. It is the value to check when Cowork in Claude Desktop for Windows reports virtualization errors on a machine that also has VMware or VirtualBox installed. Run `bcdedit` from an elevated prompt and confirm that it reads Auto. If it doesn't, run this command and restart:

```
bcdedit /set hypervisorlaunchtype auto
```